**Q: I'm about to open my first pull request against anthropics/terraform-provider-anthropic. Is there anything in CI that catches changes that would break people's existing Terraform configs?**

Yes. The repository has a CI job named `breaking-changes`, and it runs on every pull request. The check that the job runs lives in `tools/tfcompat/` and is called tfcompat. Its purpose is to detect whether your version of the Anthropic Terraform provider rejects, replaces, or changes something that the base version did not. Because the job runs on every pull request, your first one will be checked too. You can also run tfcompat locally, from the repository root, with Go and Terraform 1.15 or later.